**Worked example: pointing the Code Modernization plugin at a repository outside the workspace**

Suppose an engineer keeps a legacy system at `/path/to/code` and labels it `billing`. In Claude Code, with the Code Modernization plugin installed, she runs:

```
/code-modernization:modernize-preflight billing --source /path/to/code
```

The `--source` option makes `legacy/billing` a symlink to the real folder. Her workspace `.claude/settings.json` already denies `Edit(/legacy/**)`, where the leading `/` ties the pattern to the workspace root. That rule matches the path of the link and not the path of the target, so the real folder needs its own protection. She extends the deny list:

```json
"deny": ["Edit(/legacy/**)", "Edit(//path/to/code/**)"]
```

She also lets Claude read the target:

```json
"additionalDirectories": ["/path/to/code"]
```

A matching `Write(path)` rule would be pointless, since such a rule is never consulted. Writes are matched through `Edit`, which therefore covers the `Write` tool too.

Because the repository is live, she considers what the early commands leave behind. Neither `preflight` nor `assess` changes a source file. Preflight does run a smoke test that compiles one file and, if there is a build system, restores and builds one small project, so build output can appear in the build's usual location.

If the analysis discovers an access key, shared artifacts show it masked, in the style `AKIA****`. The inventory goes into a gitignored `SECRETS.local.md`, or into `~/.modernize/billing/` outside git. Passing `--show-secrets` would place the raw value in that quarantine file only, and the `harden` command would keep the hunk removing the credential in a separate gitignored patch.